To repeat the last table action while in a table in Claude Docs, press Cmd+Y on a Mac or Ctrl+Y on Windows. That combination is also one of the two Redo shortcuts, the other being Cmd+Shift+Z on Mac and Ctrl+Shift+Z on Windows. Reversing a change uses Undo, which is Cmd+Z or Ctrl+Z, and selecting everything uses Select all, which is Cmd+A or Ctrl+A.